An architecture practice on Claude Enterprise has three internal tools that touch its permitted network ranges. One draws a status page, one pushes changes when a branch office opens, and one compiles a broad quarterly report on the organization. The IT lead must decide what each tool's credential may do.

The Admin API's IP allowlist endpoints, in beta under `anthropic-beta: admin-ip-allowlist-2026-10-22`, accept an Enterprise Admin API key that has one of three scopes:

| Scope | What it allows |
| --- | --- |
| `read:ip_allowlist` | Read the list |
| `write:ip_allowlist` | Read and replace the list |
| `read:org_audit` | Read the list and other organization data |

The status page needs `read:ip_allowlist`. The tool that pushes changes needs `write:ip_allowlist`, which already includes reading. The quarterly report suits `read:org_audit`. The primary owner creates each key in claude.ai.